The pipeline record of the grant-rfp-writer skill, in Anthropic's Small Business plugin, keeps every opportunity ever touched in one place with one of seven states:

| State | Means |
|---|---|
| Watching | Forecast or anticipated, not yet posted |
| Reviewing | Posted, go/no-go in progress |
| Pursuing | Go decision made, drafting |
| Submitted | In, with the submission date and confirmation |
| Won | Awarded; post-award obligations now apply |
| Lost | Not awarded, with the debrief if one was taken |
| No-bid | Declined, with the reason |